If your own workers lost their environment key in a self-hosted Claude Managed Agents database restore, issue a replacement for their environment with `cma-server-admin mint-key`:

```bash
echo "$ANTHROPIC_API_KEY" | ./cma-server-admin mint-key \
  -base-url http://127.0.0.1:8400 -env <env-id> -key-file -
```

The opposite problem is a key that the restore made valid again after you had revoked it. Disabling it takes the key's ID, such as `etok_01AbCdEfGhIjKlMnOpQrStUv`, along with the environment ID, and the command for that is `revoke-key`:

```bash
echo "$ANTHROPIC_API_KEY" | ./cma-server-admin revoke-key \
  -base-url http://127.0.0.1:8400 -env <env-id> \
  -key-id etok_01AbCdEfGhIjKlMnOpQrStUv -key-file -
```